Two plus three plus three makes eight, the number of tools shown on a Claude marketplace entry built around the client data of financial advisors. The pair carries the prefix `contacts`, as in `contacts_search_contacts`. One trio begins with `meetings`, as in `meetings_get_transcript`, and the other begins with `ai_results`, as in `ai_results_list_results`. That set of eight belongs to Zocks, listed at claude.com/marketplace/plugins/zocks.